Anthropic has no control over which tools plugin developers make available, and it cannot verify that the tools will work as intended or stay unchanged. For that reason, users are warned to use plugins only from developers they trust. The caution is printed on the Claude marketplace listing for the Oxford Economics MCP connector.